**Q: I planned to reuse one enum for Workspace roles in both my requests and my response parsing for the Claude API. They're the same list, surely?**

The lists differ by one value. The `workspace_role` field of a `WorkspaceMember` object has the type `WorkspaceRole` and can be any of five values: `"workspace_admin"`, `"workspace_billing"`, `"workspace_developer"`, `"workspace_restricted_developer"` or `"workspace_user"`.

The request side is narrower. Create Workspace Member (`POST /v1/organizations/workspaces/{workspace_id}/members`) takes a `workspace_role` of type `NoBillingWorkspaceRole`, which cannot be `workspace_billing` and so has four values. An enum built from the request list would be missing `"workspace_billing"` for the object type, and one built from the object list would offer a role that this endpoint does not assign.